The `language` setting in the React Native wrapper for the Zoom Meeting SDK is consumed by the native bridge during `updateMeetingSetting`. That is an observed setup detail in the Android setup notes belonging to the React Native Meeting SDK skill of the partner-built Zoom plugin, which lives in the GitHub repository anthropics/knowledge-work-plugins and helps Claude plan, build and debug Zoom integrations.